**We don't use Express. Can an MCP TypeScript SDK v2 server run on Fastify, or on Cloudflare Workers?**

Both work. Besides Express, v2 of the MCP TypeScript SDK has adapters for Hono and Fastify, published as `@modelcontextprotocol/hono` and `@modelcontextprotocol/fastify`. On web-standard runtimes (Cloudflare Workers, Deno, Bun), exporting the handler from `createMcpHandler` is the whole mount:

```typescript
const handler = createMcpHandler(createServer);
export default handler;
```

Here `createServer` is your factory function returning an `McpServer`. On those runtimes, put `Host` and `Origin` header checks in front of the handler, as described in the SDK's web-standard docs at `https://ts.sdk.modelcontextprotocol.io/v2/serving/web-standard.md`.